# How to finish preparing a connector submission

Once the tools of an MCP connector are built, these steps get it ready for Anthropic's connector directory.

1. **Call each tool with valid parameters.** Exercise every tool through the MCP Inspector and as a custom connector in Claude. The portal's **Test & launch** step asks you to confirm that you did. Every valid call must come back with a successful response.

2. **Call each tool with bad input.** The server should catch invalid data and return an error message the caller can act on, instead of accepting it silently. Replace any bare "Bad Request" or "Internal Server Error", since generic errors without detail fail review.

3. **Check whether the server calls `ui/open-link`.** If it does, declaring allowed link URIs is recommended. An HTTPS origin that you declare opens without asking the user to confirm. A custom URI scheme that you declare opens the same way outside Claude Desktop. Other web links continue to show a prompt.

4. **Write the documentation.** A help-center article or blog post satisfies the requirement, so a full documentation site is unnecessary.

5. **Decide when the docs go public.** The deadline is your publish date. If the connector is still unannounced, give Anthropic the docs privately during review and release them by the day you publish.

As an illustration, a note-taking service whose server opens notes in its web app through `ui/open-link` would declare that app's HTTPS origin. It could send Anthropic a draft help-center article during review and make the article public by the publish date.